Olumide leads a small team that uses Claude Code on Linux. One developer needed Chromium for browser tests and changed a sandbox option to get it running. Now a colleague suggests copying that change everywhere, including to projects that never launch a browser. Olumide has to decide whether to agree.

The option is `sandbox.allowNestedUserNamespaces`. Set to `true` in Claude Code's `settings.json`, it lets sandboxed commands on Linux create user namespaces, which tools like Chromium need.

Anthropic's advice in the Claude Code changelog points against copying it broadly: "Turn it on only where you need it." The reason is what Anthropic calls "a real tradeoff": code from a sandboxed command can end up running outside the sandbox, and none of the sandbox's restrictions should be relied on while the setting is on. Following that advice, Olumide keeps it for the browser-testing work and leaves it off elsewhere.